The plan for restructuring a bus timetable app's data importer was agreed that morning. Many hours into the session, Claude Fable 5 asks whether it may begin the last module, though it already has everything it needs. Occasionally the same early stop takes another form: a text-only line like "I'll now run X" with no tool call behind it.

Both cases are rare and appear deep into long sessions. The developer can simply answer "continue" or "go ahead and do it end to end." To define when a pause is appropriate, he pairs that with a checkpoint instruction:

```text
Pause for the user only when the work genuinely requires them: a destructive or irreversible action, a real scope change, or input that only they can provide. If you hit one of these, ask and end the turn, rather than ending on a promise.
```

If the importer later becomes an autonomous pipeline, he should add a system reminder saying that the user is not watching and cannot answer mid-task.